**The `experimental-claude-tag-2026-10-21` beta header**

`experimental-claude-tag-2026-10-21` is the beta header for the Claude Tag API, which is still in beta and open to Claude Enterprise organizations only. Among the operations behind this header is channel removal, which deletes a Slack channel's data from Claude Tag. It isn't a lighter or separate kind of deletion: the API carries out the same removal that an organization owner makes in claude.ai.